# How to move an agent from a read phase to a write phase

Some agents inspect data first and act on it later, with different tools and instructions in each phase. The tool runner, the beta helper in the Claude API SDKs that runs the tool-calling loop, can make this switch during a run. The two techniques below work only on models that support mid-conversation system messages and tool changes.

**1. Prepare the runner.** Create it with the `inline-tools-2026-09-15` beta, on a platform that accepts that beta. Both tool helpers depend on it.

**2. Swap the tools with the helpers.** In Python, call `remove_tools()` for the tools the agent is done with and `add_tools()` for the new ones. TypeScript and PHP spell them `removeTools()` and `addTools()`, Java uses the singular `removeTool()` and `addTool()`, and C# and Go use `RemoveTools()` and `AddTools()`.

**3. Add the new instructions at the end.** Take over the message history, meaning your code manages the conversation's messages for that turn, and append a system message after the turn's tool results.

**4. Leave sent content alone.** Rewriting the original system prompt or tool list looks simpler, but it can fail in two ways:

- Where message threads are available, the runner uses one by default. A thread doesn't allow edits to the system prompt, the tools, or the fixed parameters. Creating the runner without a thread lifts that restriction.
- On models with preserved thinking, an edit to the system prompt, the tools, or an earlier message invalidates the thinking blocks that follow it. The next request can come back with a 400 error, and this can happen when you never requested thinking.

The two causes are separate, so running without a thread addresses only the first.